# How to manage federation issuers, rules and rule workspaces with the Anthropic Python SDK

Federation resources sit under `client.organization.federation` in the Anthropic Python SDK. Here `client` is the SDK client and `**params` means the keyword arguments of a request.

**Work with an issuer.** Call `client.organization.federation.issuers.create(**params)`, which posts to /v1/organizations/federation_issuers. Read it later with `retrieve(federation_issuer_id)`, a GET to /v1/organizations/federation_issuers/{federation_issuer_id}, and change it with `update(federation_issuer_id, **params)`, a POST to that path. Each gives you a `FederationIssuer`. Use `list(**params)` for a `SyncPageCursor[FederationIssuer]` from GET /v1/organizations/federation_issuers.

**Work with a rule.** The `client.organization.federation.rules` resource follows the same pattern on /v1/organizations/federation_rules. Its `create` (POST), `retrieve(federation_rule_id)` (GET on the ID path) and `update(federation_rule_id, **params)` (POST on the ID path) return a `FederationRule`, and its `list` (GET) returns `SyncPageCursor[FederationRule]`.

**Attach and detach workspaces.** A rule's workspaces are reached through `rules.workspaces`, on the path /v1/organizations/federation_rules/{federation_rule_id}/workspaces.

```python
def rule_workspaces(client, rule_id, workspace_id, add_params):
    ws = client.organization.federation.rules.workspaces
    added = ws.add(rule_id, **add_params)    # POST, FederationRuleWorkspace
    current = ws.list(rule_id)               # GET, SyncPageCursor[FederationRuleWorkspace]
    removed = ws.remove(workspace_id, federation_rule_id=rule_id)  # WorkspaceRemoveResponse
    return added, current, removed
```

Watch the argument order. Both `add` and `list` begin with the rule ID. The signature of `remove` is `remove(workspace_id, *, federation_rule_id)`, so the workspace ID comes first and the rule ID must be passed by keyword. That call sends DELETE to the workspaces path with /{workspace_id} appended.